**Q: We replay stored conversations from a second AWS account and get `organization_binding_mismatch`. I thought "organization" only meant an Anthropic org. And what's the end-user version of this?**

The term is broader. In the beta Messages API, a `thinking_dropped` entry in `input_transformations` reports a block removed from the prompt. The reason `organization_binding_mismatch` means the block was created under a different organization, which can be an Anthropic organization, an AWS account or a Google Cloud project, and the requesting organization is not one of the block's additional organizations.

The reason `end_user_binding_mismatch` covers two cases: the block was created for a different end user, or it was removed by the consumer-organization binding. You see either reason only with the header `anthropic-beta: thinking-binding-controls-2026-08-01`.